**Block kinds in a beta Claude response, grouped by purpose (C#)**

Eighteen kinds of block can be picked out of a beta Messages response in the Anthropic C# SDK.

- Text and thinking: `Text`, `Thinking`, `RedactedThinking`
- Tool calls: `ToolUse`, `ServerToolUse`
- Tool results: `WebSearchToolResult`, `WebFetchToolResult`, `AdvisorToolResult`, `CodeExecutionToolResult`, `BashCodeExecutionToolResult`, `TextEditorCodeExecutionToolResult`, `ToolSearchToolResult`
- MCP: `McpToolUse`, `McpToolResult`, `McpToolListing`
- Others: `ContainerUpload`, `Compaction`, `Fallback`

Prefixing any of these names with `TryPick` gives the matching narrowing method on `BetaContentBlock`.

```csharp
if (block.TryPickCompaction(out BetaCompactionBlock? compaction)) { /* Compaction variant */ }
```